Rocket Money is a personal finance app that millions of people use to track their spending, cancel subscriptions, negotiate bills, and automate savings. The company's newest innovation, according to Anthropic's customer case study, is Rowan, a financial agent built on Claude. People reach Rowan by text message. They ask a question in plain language, and Rowan does the work.